An agency developer, Renée, keeps her team's blue palette in the project's CLAUDE.md. For one client pitch she needs a page in green, and she's about to edit that file temporarily and revert it afterward.

She doesn't have to. The page is a Claude Code artifact, a live web page published from a session to claude.ai on Pro, Max, Ultra, Team, and Enterprise plans, and its visual design follows a fixed order of precedence:

1. The prompt comes first.
2. The project's design system, meaning its recorded colors, fonts, and spacing, comes next.
3. Claude's own choices come last.

Renée can leave CLAUDE.md alone and say in her prompt that this artifact should use green as its primary color. The prompt outranks the design system, and the design system still outranks whatever Claude would pick by itself.